After a research project ends, the lab's systems administrator archives its Claude Workspace. He expects the encryption key registered for it to show as unused, yet it still appears to be in service, and he suspects a bug.

The behavior is by design. In the Claude API (beta), an external key config, the object that `POST /v1/organizations/external_keys` creates, has an `attachment` field. Its `type` is either `"attached"` or `"unattached"`, and it tells whether any workspace uses the config to encrypt its data:

```json
"attachment": {
  "type": "attached"
}
```

The check counts both live and archived workspaces, because an archived workspace's data remains encrypted under the config. Deleted workspaces are excluded. The archived project workspace therefore keeps the config `attached`; the value is `unattached` when no live or archived workspace uses it.